A VP of engineering is told to shorten incident times, but her small team has no hours to spare for building heavier process. She asks whether any startup has gained order without slowing down.

"The Claude Tag guide for startups", published by Anthropic on November 13, 2026, reported that mean time to resolve issues improved with Claude at NavigateAI, which builds AI copilots for construction field teams. Claude Tag is used by adding @Claude to Slack channels. In one case, Claude had the root cause eight minutes after a Sentry alert fired, and the fix merged 93 minutes after the alert.

Mike Chen, NavigateAI's head of engineering, explained it this way: "Fast-moving startups typically have to pick speed over structure. Claude Tag gives us both. It's a brain that connects the dots across all our tools, so we get the structure without having to build it ourselves."